The artifacts tab in Claude serves two purposes. It is where a user starts a new artifact from a template, and it is where the user accesses every artifact they have made along with those that others have shared with them. Artifacts are items such as documents, slide decks, designs, animations, and dashboards, and what a user can make depends on their plan.